The `user_ids[]` filter on `GET /v1/compliance/apps/sessions/remote` accepts between 1 and 10 values and limits the Compliance API remote session list (Claude Enterprise organizations only) to those users. The IDs come from the List organization users endpoint. Matching is done against the user who owns each session. A session owned by an agent has no owning user, so setting the filter drops every agent-owned session from the results, and that includes agent-owned Claude Tag sessions.